# How Tool History Breaks Preserved Thinking

On the Claude API, preserved thinking means that a replayed `thinking` block is usable only when the conversation before it is unchanged. The API verifies this with the *prefix check*, and its diagnosis header names a failure with a `pattern` word and a `kind`. Three patterns share the kind `blocks_modified` and come from the way a harness stores tool traffic.

The first is `tool_results_rewritten`. A harness sends a long tool output, then shortens or empties that `tool_result` a few turns later. The later request no longer matches what preceded the thinking. Size limits therefore belong before the first send, so that the bounded output is the only version the API ever sees. When old results have to go later, server-side context editing does the clearing: `clear_tool_uses_20250919`, under the beta `context-management-2025-06-27`. Pruning on the client is acceptable only at a declared boundary, and only as a pure function of the growing history.

The second is `tool_use_rewritten`. Here the harness normalizes the arguments that the model produced, perhaps to suit the function it is about to call, and the normalized form ends up in the history. The `tool_use.input` value has to be echoed exactly as it arrived. Normalization is applied to a copy, and that copy is used for execution alone.

The third, `reserialized`, is wider. Many blocks of different types each differ a little because the history passed through the application's own message model. Interior whitespace shifts, numbers are formatted differently, keys are coerced, or text is trimmed. Typical culprits are `from_dict`/`to_dict` pairs, JSON re-encoding of the history and `.strip()` on content. The remedy is to persist the wire JSON and replay it, never rebuilding messages from domain objects.